Elena's agent for an accounting firm has a growing chain of `if` and `elif` branches, one per tool, to decide which Python function to run whenever Claude asks for something by name.

The Claude Cookbook tutorial on Programmatic Tool Calling (November 24, 2025, Anthropic Python SDK, `claude-sonnet-4-6`) handles this with a dictionary. Each key is the `name` from a tool definition, and each value is the Python function that implements it:

```python
tool_functions = {
    "get_team_members": get_team_members,
    "get_expenses": get_expenses,
    "get_custom_budget": get_custom_budget,
}
```

In the tutorial's traditional tool-calling loop, when a Claude API response stops with `tool_use`, the application reads the requested name and input from each tool-use block and dispatches in one line:

```python
tool_name = block.name
tool_input = block.input
result = tool_functions[tool_name](**tool_input)
```

Elena can replace her branches with this lookup and add one entry per new tool.